**Q: How do I authenticate with a JWT in the Zoom Windows Meeting SDK, and how do I check the outcome?**

Use the `IAuthService` interface. The Windows reference in the partner-built Zoom plugin, in Anthropic's knowledge-work-plugins repository, lists five methods for it. `SDKAuth(AuthContext&)` authenticates with a JWT, `SetEvent(IAuthServiceEvent*)` sets the auth callback, and `LogOut()` logs out. Those three each return an `SDKError`.

The remaining two are getters with their own return types. `GetAuthResult()` gives the auth status as an `AuthResult`, whose values include `AUTHRET_SUCCESS` for successful authentication and `AUTHRET_JWTTOKENWRONG` for an invalid JWT token. `GetAccountInfo()` gives the account info as an `IAccountInfo*`.